Mei works with two Claude Code sessions open, one on a mobile app and one on its backend. She asks Claude in the backend session to tell the app session that an endpoint was renamed. The reply is uncertain, and her first impulse is to repeat the request straight away.

She is using cross-session messaging, in which one Claude Code session sends a message to another. Two results leave delivery in doubt, with `<name>` standing for the recipient:

- `Not confirmed: <name> may still get it`
- `Timed out partway: <name> probably didn't get it`

Neither wording says for certain that the message was lost. For both, Claude Code's recovery step is to check the receiving session for the message before asking Claude to send it again. Mei switches to the app session, looks for the note about the endpoint, and requests another send only if it is missing.